**Got a 503 when choosing a plugin version. Outage or scan?**

*Claude Enterprise Plugins API, content scanning enabled. The version's scan shows `errored`.*

Look at the `reason` in its `content_scan`. When `status` is `errored` and `reason` is `scan_unavailable`, a request to serve the version checks the scan again, and that result determines the response: `503` if the result is still unavailable, or `400 scan_failed` if the scan could not run. In this state the response doesn't show whether the plugin is withheld from members.

Other bad outcomes are definite. While scanning is on, a version that is `errored` for any other `reason`, or `completed` with `assessment` `fail` or `unknown`, is withheld from members, and asking to serve it returns `400 scan_failed`.